**Q: Say I start the multi-agent-swarm launch command without handing it my task list, but I do have one written already. I can still point it at the file, and it checks it, correct?**

Correct. In the launch command shown in the command-development skill of Anthropic's plugin-dev plugin, interactive mode includes an AskUserQuestion prompt with the header "Task setup" that asks, "How would you like to define tasks?" Its three choices are File (a task list file is ready), Guided (create tasks interactively) and Custom (another approach).

Picking File makes this Claude Code slash command ask for the file path and then validate that the file exists and has the correct format. Picking Guided starts iterative task creation.